How many bulk jobs can an agent have open at once? A gym chain's developer guessed twenty, built a home-made counter around that figure, and now finds that some branches' class-feedback reports never begin.

Each report job is a dynamic workflow run in Claude Managed Agents (beta), where the limit on open runs is 10 by default. A start attempted at the limit is refused with the `error.type` `max_workflow_runs_error`. That value appears only on the `workflow_run.error` event, never in the `result.error` of `workflow_run.status_ended`. Because no run was created, the event's `workflow_run_id` is `null`.

```python
def hit_open_run_limit(error_event: dict) -> bool:
    return error_event["error"]["type"] == "max_workflow_runs_error"
```

Calling this Python check from the `workflow_run.error` handler detects the refusal directly. The handler must not look up a run by id in this case. The event arrives on the primary thread's stream and has no webhook.